Exactly 90 days of remaining validity is not enough in one case, because the threshold is more than 90 days. For any certificate authority (CA) certificate that you bring to an MCP tunnel in Claude Enterprise, the current date has to fall within the certificate's validity period. The stricter threshold is added on top of that rule only when the tunnel uses the certificate option named "Your own CA".